A genealogy hobbyist's Python script turns a family tree into a narrative history with Claude Opus 5.6. One-page biographies come back without trouble. For a five-generation saga, she gives the reply far more room by setting a large `max_tokens`, the cap on output length. The same plain `client.messages.create()` call now ends in `ValueError`.

The exception comes from a guard in the Claude API Python SDK. The SDK estimates how long a non-streaming request will take and refuses one that it expects to exceed about 10 minutes. Its reason is that idle connections drop, so a long silent wait for one complete reply is at risk.

The guard applies to non-streaming requests. She can suppress it by using `client.messages.stream()`, which delivers the reply incrementally, by passing `stream=True` to `messages.create()`, or by explicitly overriding `timeout`.